**Q: I assumed files that Claude produces with tools are fetched from the same `chats/files` path as other chat files in Anthropic's Compliance API. Is that how it works?**

A: The Compliance API gives them a path of their own. Files that the assistant created via tool use, called Claude-generated files, live under `chats/generated-files` and are identified by a `claude_gen_file_id`:

```
GET /v1/compliance/apps/chats/generated-files/{claude_gen_file_id}
GET /v1/compliance/apps/chats/generated-files/{claude_gen_file_id}/content
```

The first request returns metadata for the generated file, and the second downloads its binary content. The `chats/files/{claude_file_id}` path is the one documented for files referenced in chat messages, with its own metadata, download and delete operations.